Marcus, a product manager for a banking app, must send his monthly numbers to a vice president who reads everything between meetings. He wants a write-up whose point is clear almost immediately.

He can run the metrics-review skill from Anthropic's product-management plugin (GitHub repository anthropics/knowledge-work-plugins), passing a time period or metric focus:

```
/metrics-review last month
```

The skill gives Claude three output-format instructions: use tables for the scorecard, use clear status indicators, and keep the summary tight enough that the reader gets the essential story in 30 seconds. The scorecard is a table built for quick scanning, with columns for Metric, Current, Previous, Change, Target and Status. The status cell reads On track, At risk or Miss. The summary runs 2-3 sentences and covers overall product health, the most notable changes and a key callout.